The Manage access screen for smart reports in Claude Enterprise saves each change the moment it is made and displays "Saved". A newly added person is the exception: nothing is stored for them until a scope (the groups, departments, or cost centers they can report on) is chosen. Clicking "Close" while someone has no scope, or while their last change couldn't be saved, brings up "Close without saving?" with an explanation that their access isn't saved.